**Q: Quick check: are Security posture attestation events in Claude's Activity Feed anonymous?**

They aren't. When a person causes an attestation activity (making, changing, or clearing their recorded statement about a control), the Compliance API Activity Feed records:

- their user ID
- their email address at the time
- the request's IP address
- the request's user agent

Any key that covers the organization and holds `read:compliance_activities` or `read:org_audit` can read all four. These values are personal data, and any copies you keep outlive the person's membership in the organization. Tell the people who attest before you begin collecting this data.